# Worked example: upgrading the Claude API code execution tool version

An application uses programmatic tool calling, where code in the code execution sandbox calls tools declared in a Claude API request. It declares `code_execution_20260120` and is moving to `code_execution_20260521`, which discloses the per-cell time limit in the tool description. Both versions are current, and neither needs a beta header. Three places mention the old string.

**The code execution tool's `type`.** This changes to `code_execution_20260521`, and it is the only required edit.

**A user-defined tool's caller list.** A sales query tool has this property, which restricts who can call it:

```json
"allowed_callers": ["code_execution_20260120"]
```

It can stay. Both version strings are accepted here and they substitute for each other: a request on the newer version satisfies a tool listing the older caller, and the reverse holds too. The following line is equivalent:

```json
"allowed_callers": ["code_execution_20260521"]
```

The array shown first has no `"direct"` entry, and that omission steers Claude toward calling the sales tool only from inside code execution. The upgrade gives no reason to add it.

**The response handler.** The application logs the `caller` field of each `tool_use` block, which reports which caller invoked the tool. The handler recognizes sandbox calls by the tag `code_execution_20260120`. This string must remain, because response blocks use that tag for code execution calls even when the request declares `code_execution_20260521`. A project-wide replacement of the old string would be harmless in `allowed_callers`, but it would stop the handler from recognizing sandbox calls.